The Claude Desktop card "This computer's ssh refuses the jump host's user name" can appear on a macOS or Linux device during an SSH remote session. Under **View details**, its last line says `the name is the jump host's`. In the user's `~/.ssh/config`, move the name out of `ProxyJump` and into a `User` line in the jump host's own `Host` block:

```text
Host bastion.corp.example.com
  User DOMAIN\user
```